**Catching 408, 409, 412, 413, 431 and 499 responses in Java**

Error handling for HTTP statuses 408, 409, 412, 413, 431 and 499 depends on the version of the Anthropic Java SDK in use. Each of these statuses received an exception class of its own in version 3.5.0 (2026-11-04), as part of a new set of classes for HTTP statuses and API error codes. Code written for earlier versions should be reviewed on upgrade, because those versions signaled the same six statuses with `UnexpectedStatusCodeException`.